**Worked example: fetching a tunnel certificate with curl on the deprecated Admin API endpoint**

Suppose you maintain an existing script that looks up a certificate on an MCP tunnel through the Claude Admin API's beta Get Tunnel Certificate endpoint. The endpoint is deprecated in favor of `/v1/tunnels` on the Claude API, but existing integrations still function during the migration window as long as they use the `mcp-tunnels-2026-05-19` beta header and the `org:manage_tunnels` scope. Once that window closes, the endpoint goes away.

First, set the two path parameters. Both are strings: `tunnel_id` is the Tunnel's ID and `certificate_id` is the Tunnel Certificate's ID. The sample values here follow the pattern of the example IDs, `tnl_` for a tunnel and `tcrt_` for a certificate:

```bash
TUNNEL_ID=tnl_01Hx9Kp2RtQvMn3sWbYdLcF8
CERTIFICATE_ID=tcrt_01JmWq4ZxnBvR7tKpY2sLdH9
```

Next, send the request:

```bash
curl https://api.anthropic.com/v1/organizations/tunnels/$TUNNEL_ID/certificates/$CERTIFICATE_ID \
    -H 'anthropic-version: 2026-10-21' \
    -H 'anthropic-beta: mcp-tunnels-2026-05-19' \
    -H "Authorization: Bearer $ANTHROPIC_API_KEY"
```

Three headers are sent. `anthropic-version` is an optional string, set here to `2026-10-21`. `anthropic-beta` takes an array of AnthropicBeta values, and this call passes a single one, `mcp-tunnels-2026-05-19`. The `Authorization` header supplies the credential as a bearer token read from `$ANTHROPIC_API_KEY`.

On success the server answers with status 200 and a JSON object describing that certificate. In the example response, `type` reads `"tunnel_certificate"`, `id` is `tcrt_01JmWq4ZxnBvR7tKpY2sLdH9`, and `tunnel_id` is `tnl_01Hx9Kp2RtQvMn3sWbYdLcF8`.